While writing up last week's outage, an engineering manager wants to know when a particular Grafana alarm first went off and when it calmed down again. The current state will not tell her that; she needs the record of changes. The Grafana endpoint reference in the grafana-api skill of `anthropics/claude-tag-plugins` lists `GET /api/v1/rules/history` for alert state-change history.

The endpoint takes `from` and `to` for the time window, `ruleUID` for the rule, and `labels_<name>` parameters for labels. The window is given in unix seconds:

```
GET /api/v1/rules/history?from=1700000000&to=1700086400&ruleUID=<uid>
```

The unit deserves attention because Grafana's time units are not uniform. The annotations endpoint, for comparison, takes `from` and `to` in millisecond epoch, so a value copied from an annotations query would be in the wrong unit here.